**Showing a placeholder after a skill's command name in Claude Code**

A skill in Claude Code can be invoked as `/skill-name`, and a placeholder like `<branch>` can appear right after that command name. To get this, remove the placeholder from the `description` field, where it would display as `&lt;branch&gt;`, and give it a new line in the `SKILL.md` frontmatter:

```yaml
argument-hint: <branch>
```

The field that does this is `argument-hint`. One caution applies to a skill that is also uploaded to claude.ai or the Skills API: confirm that the destination accepts this field before making the change.